**Q: A role called "Channel managers" followed by a Slack channel name and ID showed up on our Claude Roles page. Where did it come from?**

It was created when someone added the first Claude Tag channel manager to that channel. Channel managers, an Enterprise plan feature that lets members set up Claude in specific channels without the Owner role, are built on custom roles. Adding a channel's first manager creates a custom role named **Channel managers** plus the channel's name and ID, carrying the **Claude Tag channel setup** permission.

Like any custom role, it works only for members on the **Custom roles** access level. Leave it as it was created: changing its permissions stops the channel's **Add managers** list from recognizing it.